Between shifts at a restaurant, a line cook has narrowed her search for a dermatologist to two candidates and wants to know more about each, see how far they are from her apartment, and reach the office before her break ends. The Vital Care Finder plugin for Claude supports all three steps. She can open a provider's profile to read about the doctor, view the locations on a map, and call the practice directly. The phone call matters because Vital Care Finder does not book appointments; scheduling is arranged with the practice itself. While she has the office on the line, she can also confirm availability and whether the doctor is in her insurance network.